**Dropping Claude's effort one level saved us money. Should I just keep going down to the bottom?**

*New to this. We have an eval, and the first cut looked great on the bill.*

Don't extrapolate from the first cut. Effort is the Claude API setting that governs how deeply the model thinks, and the savings from lowering it saturate stepwise: each step down saves less than the one before, while variance grows. You get a smaller discount and less consistent results with every further step.

In an eval-driven cost-reduction search, end the descent once the differences fall inside your eval's noise band, meaning the variation that you see between repeated runs. This shape was measured on representative benchmark evals, so confirm it on your own.